**Q: My agent saved something wrong in its memory. Do I have to start a session and ask it to fix the file?**

No session is needed. Claude Managed Agents memory stores (beta) can be managed directly through the API, where each memory is a text document addressed by a path. Correcting bad memories is one use. Others are building workflows to review what's stored and seeding a store with content before any session runs. The Python SDK exposes `list`, `retrieve`, `create` and `update` under `client.beta.memory_stores.memories`. If you set beta headers yourself, memory store calls use `agent-memory-2026-07-22`, and sending it together with `managed-agents-2026-04-01` returns a `400` error. Amazon Bedrock uses `managed-agents-2026-04-01` for these calls instead.